Accuracy per round is all that appears in the report for a Claude-powered parking-sign interpreter, and the developer cannot find latency or cost anywhere on the page.

This is the lite report of the Claude API eval hill-climbing loop (`/claude-api hillclimb`), which shows only the primary metric. In that setup the markdown status table is what carries the remaining columns: guardrail metrics, performance figures such as s/turn, `$/run` and `spend`. So when the lite report is in use, the table is pasted into chat under the round's one-line headline, and a link to the report does not replace it.

The same table sits at the top of `narrative.md` after every round. With the full viewer, a pointer to `report.html#tab=summary` takes the place of the pasted table.